Some Enterprise Frontier Safeguards (EFS) customers hold their own key and their own storage bucket. For them, onboarding has an extra task. Once the platform has checked eligibility, created and marked the user profile, and gone through the step in which Anthropic gives its approval, the next thing the platform does is set up the customer's bucket and key.